A theater box-office chatbot switches to freshly reorganized notes whenever the rebuild job stops, and one morning it forgets half the seating rules. The script treated "stopped" as "succeeded".

The rebuild is a dream, a Claude Managed Agents job (research preview, Claude API) that builds a new memory store from an existing store and past sessions. It can end in three ways:

| `status` | What happened | Output store |
| --- | --- | --- |
| `completed` | Finished successfully | `outputs` holds the new, fully populated store |
| `failed` | Ended with an error | Left as-is, with whatever was written before the failure |
| `canceled` | Run was canceled | Left as-is, with partial contents |

The script should attach the output only on `completed`. After `failed` or `canceled`, the partial store persists, so the developer can inspect what was produced before the run stopped, or clean it up through the Memory Stores API if it isn't needed.